**Importing `BetaBrowserNavigateInput`**

`BetaBrowserNavigateInput` is the typed object that the `navigate` member receives in a driver built on `BetaAbstractBrowserToolset20260801`, the beta browser toolset class in Anthropic's Python and TypeScript SDKs. A member is one browser action that the driver implements. Every member is given the call context along with a typed input of this kind. Each SDK exports the input types from its own module:

```python
from anthropic.types.beta import BetaBrowserNavigateInput
```

```typescript
import type { BetaBrowserNavigateInput } from "@anthropic-ai/sdk/resources/beta";
```